# Choosing an `ENABLE_TOOL_SEARCH` value in the Claude Agent SDK

Tool search defers tool definitions and lets the agent discover them on demand. The `ENABLE_TOOL_SEARCH` environment variable controls whether and when that deferral happens. The size of the tool set is the main thing to decide on.

**Dozens of tools or more: leave it unset.** Tool search is on by default, and `true` behaves the same way. Large sets gain the most, because 50 definitions can take 10-20K tokens and selection accuracy degrades beyond 30-50 loaded tools. Each search costs one extra round-trip, and for a large set the smaller context on every turn offsets that cost.

**Fewer than about 10 tools: consider `false`.** When a handful of definitions fits comfortably in the context window, loading everything upfront is typically faster. With `false`, tool search is off and every definition is in context on every turn.

**A tool set whose size varies: consider `auto`.** Definitions load upfront until the ones that can be deferred reach 10% of the model's context window. Tool search activates at that point. It can remain on in the same conversation even if those definitions later fall below 10%.

**Cases where the choice is made for you.** Unset and `true` share the same fallbacks. The SDK loads definitions upfront on models earlier than Opus 4 and Sonnet 4, on Google Cloud's Agent Platform models earlier than Claude Opus 4.5, Sonnet 4.5, and Haiku 4.5, and on Microsoft Foundry deployments hosted on Azure. For a model on the SDK's unsupported-model list, no value of the variable overrides upfront loading.